Can one rule cover every branch of a repository, or does each branch need its own? Hana, who maintains build tooling for a university research group, faces that question while granting her pipelines access to Anthropic through Terraform.

The answer lies in `match.subject_prefix` on the `anthropic_federation_rule` resource of the Anthropic Terraform provider (public beta). It is compared with the `sub` (subject) claim of the verified JWT. Despite its name, it is an exact match unless the value ends with `*`; only then does it become a prefix match. The provider documentation's example value therefore matches just that one subject:

```terraform
match = {
  subject_prefix = "repo:my-org/my-repo:ref:refs/heads/main"
}
```

To cover several subjects, Hana shortens the value to their shared beginning and ends it with `*`. A wildcard-only value like `*` does not satisfy the requirement that `match` contain a `subject_prefix`, `claims` or `condition`.